**Continuing the weather example in Rust**

Developers who finished the Rust weather server in the Model Context Protocol (MCP) server quickstart can point the Rust client from the "Build an MCP client" tutorial at it. Building the server comes first, since the client launches the server's built executable. After that step, the client is run with the path to the binary under `weather-server-rust`, along these lines:

```bash
cargo run -- ../weather-server-rust/target/debug/weather
```